Claude Code's diff mod, the plugin behind the `/diff` pane, runs git's `--shortstat` only after a file listing turned out too long for the host to return whole. The built-in panel differs: it runs `--shortstat` first, or in the same git after a short listing of that base. Once the mod has met an overlong listing, later fetches of that comparison base run `--shortstat` first and list files only when it counts 500 changed files or fewer.